`https://api.anthropic.com/v1/organizations/` is the base URL for the Claude Admin API endpoints that manage Workload Identity Federation (WIF) resources: service accounts, federation issuers and federation rules. Each call to them carries two things, the API version header and an OAuth access token that holds the `org:admin` scope. Anthropic grants that scope only to users and service accounts with the admin role. An Admin API key is no substitute here. The WIF endpoints do not accept such keys, which means `x-api-key` authentication does not work for them.